**Q: Writing a multi-cloud Claude client. Do I need a lookup table mapping preserved-thinking beta names per platform?**

Track availability instead of names. Platforms that offer these betas use the same names, but not every platform offers each one, and each beta's own page lists its platforms. For any platform not listed, read that platform's documentation before assuming support. The check itself, which invalidates a `thinking` block after earlier history is edited on models such as Claude Opus 5.5, still runs on the cloud platforms. Where the controls are missing, you can't run the opt-in test with `drop_block` or `error`. Your client then needs a recovery path for a 400 from the check: strip the thinking, retry, and record and persist the strip.